**Q: We launch Claude Cowork company-wide soon. What internal support should exist so people aren't left stuck?**

Anthropic's administrator guidance recommends four channels. First, create a dedicated communications channel for questions, tips, and troubleshooting, with champions (enthusiastic adopters who help their peers) active there daily for the first month. Second, hold weekly office hours where users bring real tasks to champions for live help. Third, start monthly user groups where teams present useful skills or plugins they built.

The fourth is your IT helpdesk. Route Claude Cowork issues to the right team, separately from general claude.ai support if possible. Have clear escalation paths ready at go-live, so users know where to report something broken and where to request access or more usage.